write-sequence is the drafting component of the Meerko plugin listed on the Claude marketplace. Its listing entry reads: "Draft a 3-step email sequence for a table, in your voice." It uses the Meerko MCP (Model Context Protocol) server. Meerko sends email sequences from the user's own Gmail or Outlook, and by default every email waits for the user's approval.